Every autumn a class of new associates arrives, and the systems administrator dreads creating yet another set of accounts and passwords by hand. She asks whether the Claude rollout will add to that pile.

The CIO FAQ in Anthropic's Claude for legal adoption roadmap lists the identity and access controls included in Enterprise plans for both Claude.ai and Claude Cowork. There are four. SSO (single sign-on) via SAML handles login. SCIM handles user provisioning, which is the creation and management of user accounts. Role-based access controls tie permissions to roles. Admin-managed plugin marketplaces let administrators provision plugins centrally. The roadmap places SSO and SCIM configuration in its first phase, laying the foundation, so she would set them up before the pilot begins.